A freelance translator spends hours copying terminology from client websites into chat windows. She wonders whether Claude could work in the browser itself and goes looking for a plugin that does this. One answer in the Claude marketplace is Kapture Browser Automation, listed at claude.com/marketplace/plugins/kapture-browser-automation.

Its listing sums it up in one line: "Control web browsers through the Model Context Protocol using Chrome DevTools". Two pieces do the work. The Model Context Protocol, abbreviated MCP, is the channel on the assistant's side, and a Chrome DevTools extension is the piece on the browser's side. Kapture joins them so that an AI assistant like Claude can control a web browser, including extracting information from websites, which is the part she needs. To get it, she opens the marketplace page and uses the "Add to Claude" link there.